In a wedding-planning assistant, users can press "try again" as often as they like. The first press after a refusal resends the request to another Claude model with the refusal's token and succeeds. A second press, built from the same saved state in the message thread, fails with a 400 error:

```text
fallback_credit_token: has already been redeemed; retry without it
```

The token is part of fallback credit, a beta Claude Platform feature (header `fallback-credit-2026-07-01`) that avoids paying to cache a conversation twice when a refused request is retried on a different model. A token that comes from a message thread is good for one use only, and the first press spent it. The app should clear the token from its saved state once it has been redeemed, and send any later attempt, including the one that just failed, without it.